The litigation-legal plugin's `demand-intake` skill, part of Anthropic's claude-for-legal repository, does not decide whether a demand letter should be sent. It recognizes that some intake sessions end with "actually, don't send — let's negotiate directly." The skill treats that result as a valid outcome and states that the intake record, the saved context about the demand, still has value even when no letter goes out.